`claude_plugin_archive_accessed` is the event that the Compliance API activity feed can record when a plugin archive from a member's personal marketplace is downloaded with the Download Plugin Version Archive endpoint of the Claude Enterprise Plugins API. It identifies the key, the plugin, the version and the member. The feed writes it only while activity events are captured for the plugin's organization, and even then a record is not guaranteed. The files are served whether or not the event is written.